Database migrations in Gustavo's repository are scattered: several services each have a `migrations` folder. He has one procedure for writing them safely, and copying it into every service would leave him with many files to keep in sync.

Claude Code can scope a skill by file pattern rather than by where the skill is placed. The `paths` frontmatter field takes glob patterns, and Claude loads the skill automatically when it works with matching files. This suits a skill that lives in the repository root's `.claude/skills/` but applies only to certain files.

Gustavo keeps a single database-migration skill in the root `.claude/skills/` folder. In the frontmatter of its `SKILL.md`, alongside `name` and `description`, he gives the `paths` field the glob pattern `**/migrations/**`. Claude then loads the skill automatically when it works with a file matching that pattern, whichever service the `migrations` folder belongs to.